# Code review: a shell script that archives a thread on Amazon Bedrock

The submitted script calls Archive Session Thread, a beta Managed Agents endpoint of the Claude API on Amazon Bedrock. A thread here is an execution thread within a session.

```bash
curl https://bedrock.$AWS_REGION.amazonaws.com/anthropic/v1/sessions/$THREAD_ID/threads/$SESSION_ID/archive \
    -X POST
```

**The path parameters are swapped.** The segment after `/sessions/` is `session_id`, the session that the thread belongs to. The segment after `/threads/` is `thread_id`, the thread being archived. Both are strings. A check on the thread ID's format would catch this mix-up, because thread IDs begin with `sthr_` and match `^sthr_(local_)?01[1-9A-HJ-NP-Za-km-z]{22}$`.

**The request is unsigned.** Add AWS SigV4 signing with `--aws-sigv4`, the key pair with `--user`, and the session token header.

**No Anthropic headers are sent.** The endpoint accepts two, and both are optional: `anthropic-version`, a string, and `anthropic-beta`, an array of beta names. The revision below follows Anthropic's reference example, which sends `2026-10-21` and `managed-agents-2026-04-01`.

Suggested revision:

```bash
if [[ ! "$THREAD_ID" =~ ^sthr_(local_)?01[1-9A-HJ-NP-Za-km-z]{22}$ ]]; then
  echo "not a thread ID: $THREAD_ID" >&2
  exit 1
fi

curl https://bedrock.$AWS_REGION.amazonaws.com/anthropic/v1/sessions/$SESSION_ID/threads/$THREAD_ID/archive \
    -X POST \
    -H 'anthropic-version: 2026-10-21' \
    -H 'anthropic-beta: managed-agents-2026-04-01' \
    --aws-sigv4 "aws:amz:$AWS_REGION:bedrock" \
    --user "$AWS_ACCESS_KEY_ID:$AWS_SECRET_ACCESS_KEY" \
    -H "x-amz-security-token: $AWS_SESSION_TOKEN"
```

The host is `bedrock.$AWS_REGION.amazonaws.com`, and the signing string ends in `bedrock`, with the same `$AWS_REGION` value used in both places.